**Do token counts on a retried request cover only the last attempt?**

*Q: Since `request_id` on a Claude Code model request span belongs to the final attempt, I've assumed the token counts do too. Still true?*

Not from Claude Code v2.1.349 on. When Claude Code logs several `api_request` events for the attempts of one request, each token count on the `claude_code.llm_request` span is the sum across those events. A span's `output_tokens`, for instance, equals the output tokens of those events added together. `request_id` and `client_request_id` still refer to the final attempt, so a span's token numbers can exceed those of the single event that shares its `request_id`. Reconcile the span against all of the request's `api_request` events. Spans come from Claude Code's tracing beta, which is off by default.